**Do I need to download entry bundles just to learn each leaf's version before checking inclusion proofs?**

You can skip that. In the Access Transparency transparency log (beta), it is true that only the leaf's own bytes in an entry bundle reveal its version. Neither the Activity Feed nor the proof endpoints report it. Verification works without knowing.

Look at which optional fields the served event has as strings. Rebuild the entry under each leaf version whose field set includes all of them, and under no other version. With no optional fields, that means every version, so both `0x01` and `0x02`. With a string `user_profile_id`, it means `0x02` alone. Compute the leaf hash of each candidate. The event verifies when its inclusion proof matches any one of those hashes.